**Q: I turned on Remote Control in Claude Code, quit my terminal app, and left the desktop running. Now I'm on the train and the Claude app shows the session offline. Why, if the computer is still on?**

Quitting the terminal app took it offline. With Remote Control, Claude runs locally the whole time, and the web and mobile interfaces are only a window into that local session. Two conditions have to hold: the computer stays on, and the `claude` process keeps running. Closing the terminal or stopping that process breaks the second one.

Sleep is handled differently, since Claude Code reconnects automatically when the machine comes back online. Next time, leave the terminal open and check the session in the Code tab of the Claude app before you go.